The ip-clause-review skill in Anthropic's ip-legal plugin defines a decision posture for ambiguous clauses. When a clause could be read to allocate IP to either party, Claude is told to flag it for attorney review and to surface the factors cutting both ways. The instruction closes with a prohibition: "Never silently decide a subjective allocation question." The call on such a clause stays with the reviewing lawyer.